Choosing an AI model for a large rewrite, a tech lead finds that several candidates can produce working code. What she wants to hear is why another company picked the one it did.

In Anthropic's customer case study, etoro CEO Yoni Assia gave his reason in one sentence: "We feel Claude has the best taste and decision-making capabilities." The context is etoro's January 2026 decision about its mobile app rebuild. etoro's engineers concluded that Claude Opus could do a big part of the initial building, and the team selected Claude Opus 4.6 and Claude Opus 4.8, working through Claude Code, to write most of the new app. The case study says judgment was what set Claude Opus apart for etoro. The statement is Assia's opinion, phrased as what etoro feels.